**The description on a memory store is just a label for the humans on my team, correct? The agent never sees it?**

That is mistaken: the agent does see it. As documented for the `anthropic_beta_memory_store` data source in the Anthropic Terraform provider, a store's `description` is included in the agent's system prompt when the store is attached. For that reason the documentation advises wording it to be useful to the agent. The field is free text describing what the store, a named container for agent memories, contains, and it can run up to 1,024 characters. When nobody has set it, the value is an empty string. In the data source, `description` is a read-only attribute.